**Architecture decision record: TLS inspection scope for our Claude Enterprise MCP tunnel**

**Context.** Our HTTP forward proxy intercepts TLS, and the tunnel stack's connections to Anthropic must pass through it. A proxy without interception would need only three steps: set its address, configure it, and continue the deployment. Ours forces a choice about which tunnel tokens it may read.

**Option A: inspect all connections.** The proxy reads the setup token and the connect token, so this option is ruled out unless we trust it with both. It needs WebSocket settings. After the tunnel client's image trusts the proxy's certificate authority (CA), the proxy can originate requests to our MCP servers, which makes OAuth a requirement on every server. We would also revoke the setup token once setup finishes. That token allows adding or revoking a CA on the tunnel, and whoever has it along with the connect token can impersonate the stack's proxy, `mcp-proxy`.

**Option B: exempt the tunnel client.** The connect token stays out of the proxy's view. Only the setup component's requests and its setup token remain visible.

**Decision.** Option B. We are not prepared to trust the proxy with both tokens.

**Consequences.**

- The network team adds an exemption for two hostnames.
- Those exempt connections have no Tenant Restrictions header, so Tenant Restrictions will not cover them.
- The setup component's connections are still inspected, so we build an image for TLS interception. That work needs Docker, cosign 3 or later, a container registry, a chosen certificate option, and the proxy's root CA certificate as supplied by the network team.